The maintainer of a code-review bot wants predictable tests. On Claude Opus 5.5, a request whose earlier messages changed after a thinking block was produced can get a 400 error or no error. That comparison is the prefix check, and there are two ways to get a single result on every request.

The first is an append-only integration: return each assistant turn exactly as received, build `system` and `tools` once per conversation, and add updates only as new messages at the end. Such code doesn't cause failures.

The second is setting `prefix_mismatch_behavior`, which requires the beta header `thinking-binding-controls-2026-08-01`. With this `thinking` value on every request, each failure becomes a 400 error that the bot can catch (Python):

```python
thinking={
    "type": "adaptive",
    "block_binding": {"prefix_mismatch_behavior": "error"},
}
```

The setting affects only the request that carries it, which is why it goes on all of them.